Symptom: a PHP script reaches the line that opens a Claude Managed Agents session stream and gets no further. One known cause is the HTTP layer. The default PSR-18 client buffers, which cannot complete on an event stream with no fixed end. Check whether the beta `streamStream()` call has a `transporter` in its `requestOptions`; if it does not, add a `GuzzleHttp\Client` constructed with `['stream' => true]`.

```php
// Never returns with the default buffered client:
// $client->beta->sessions->events->streamStream($session->id);

$stream = $client->beta->sessions->events->streamStream(
    $session->id,
    requestOptions: ['transporter' => new GuzzleHttp\Client(['stream' => true])],
);
```